People who want Claude to help write text for a Discord community can find a set of writing skills for that purpose in the Claude marketplace. Those skills come from Automations.app, which developed them independently, and the listing states that Discord has no affiliation with them and has neither sponsored nor endorsed them. The plugin is called Discord Messages Skills by Automations.app.